**Cheat sheet wanted: Anthropic SDKs where `.stream()` goes by another name**

*Writing onboarding notes for a polyglot team. For each language I need the call that opens a Claude stream and the thing that builds the full message.*

Five Anthropic SDKs name their Messages API streaming call something other than `.stream()`. Each also has an accumulation helper, which collects the stream's events into the complete `Message` object.

| SDK | Streaming call | Accumulation helper |
|---|---|---|
| C# | `.CreateStreaming()` | `.Aggregate()` |
| Go | `.NewStreaming()` | `message.Accumulate()` |
| Java | `.createStreaming()` | `MessageAccumulator` |
| PHP | `->createStream()` | `MessageAccumulator` |
| Rust | `.create_stream()` | `.accumulate()` |

Watch the near-duplicates: Java and C# differ only in capitalization, while PHP and Rust say "stream" where Java, C# and Go say "streaming".